The `ai-tool-handoff` skill in the corporate-legal plugin of Anthropic's `claude-for-legal` repository organizes a handoff to Luminance or Kira into four steps: prepare the batch, load it (or instruct the loader), QA the output, and apply a judgment layer. Step 1 has three parts. Documents for the batch are identified from the VDR (virtual data room) inventory, extraction targets are specified per `~/.claude/plugins/config/claude-for-legal/corporate-legal/CLAUDE.md`, and the materiality threshold is noted so that the tool's output can be filtered.